**Q: I thought creating a batch would hand back a list of Claude's replies, so I tried looping over the return value. What did I actually get?**

You got a batch object, which describes the job and holds no model answers. The Message Batches API runs asynchronously, so in the Anthropic Python SDK `client.messages.batches.create(...)` gives you a handle for later calls. With `requests` as your list of `Request` entries:

```python
message_batch = client.messages.batches.create(requests=requests)

print(f"Batch ID: {message_batch.id}")
print(f"Status: {message_batch.processing_status}")
```

Keep the `id`. You pass it to `client.messages.batches.retrieve(message_batch.id)` to check progress and to `client.messages.batches.results(message_batch.id)` to read the replies. The `processing_status` field reports where the batch stands, and `"ended"` is the value that means processing is over.